**How far the async tools setting reaches in a multi-agent session**

An agent that calls a slow tool can fall silent for minutes, and its users have no way to ask it anything until the tool returns. Claude Managed Agents, in beta under the header `managed-agents-2026-04-01`, offers async tools for this situation. The agent writes short scripts, makes its tool calls from them, and carries on working and answering messages while the calls are in flight.

The switch belongs to the session. One value, `async_tools` set to `{"type": "enabled"}`, applies to the primary thread, to subagents, and to the threads of workflow runs.

That reach brings a matching requirement on models. Consider a coordinator agent that lists two predefined agents: one that it uses as a subagent for data extraction, and one that runs in a reporting workflow. Checking the coordinator's model isn't sufficient. All three agents need a model that supports async tools.

Cost planning has to happen at the same moment as the switch. With the Python SDK, creation looks like this:

```python
session = client.beta.sessions.create(
    agent=agent.id,
    environment_id=environment.id,
    async_tools={"type": "enabled"},
)
print(session.id, session.async_tools.type)  # sesn_01... enabled
```

After this call returns, two things are settled for the life of the session. Async tools stay on, because the setting can't be edited. The session also stays without a budget, because this request included none and a session budget can't be added later. Since async tools can raise both runtime and token costs, a developer who wants a limit includes the budget when creating the session. Its amount is in cents, so "500" means $5.